A contractor inherits a furniture retailer's agent that already has a test runner and recorded runs. He only wants the build to fail when something regresses, and he would rather not redo the rest. The `/author-commerce-evals` command in the commerce-builder Claude Code plugin takes an argument that picks the job: `design`, `author`, `ci`, or the name of a flow or dataset. Its work has four steps: fix the case schema (Step 1), build the runner (Step 2), author the first cases (Step 3), and run, gate and iterate (Step 4). `design` runs all four, `author` runs only Step 3, and `ci` runs only Step 4. The contractor types:

```
/author-commerce-evals ci
```

If the job is unclear, the command tells Claude to ask which one is wanted.